**A newly linked organization changes last quarter's total**

Suppose an organization is linked under a parent in November. A combined report for September, run afterward, includes that organization's September usage, although it hadn't joined then. Had a child left instead, all of its usage would vanish from the report. Any child with HIPAA readiness enabled is excluded silently, with no marker in the response. These rules govern the summed results that Claude's beta Usage and Cost Analytics API returns, on usage and cost alike, to a parent-level `read:analytics` key.